Nobody on the staff of a museum audio-guide app wants to write a script to stop one Claude workspace from writing to their cloud bucket. They'd like a settings page.

The Claude Console has one. The bucket is customer-owned storage under Enterprise Frontier Safeguards (EFS, in beta), which keeps Sealed Safety Data in your own cloud account. After the workspace's open Safety Cases are answered and closed:

1. Open the workspace's **Data retention** page at https://platform.claude.com/data-controls/retention.
2. Pick the new destination: another bucket under **Sealed Safety Data storage**, the **Anthropic managed** card, or the **Legacy ZDR** (Zero Data Retention) card if it's listed. Talk to the Anthropic account team before selecting another bucket. Either card takes the workspace off EFS.
3. Check **Safety Case and Transcript storage**. If it still shows the bucket, change it too.
4. Save.

To retire the bucket entirely, repeat these steps for every workspace that uses it.